A second-year PhD student has a qualifying exam approaching and still has not settled on a thesis direction. She would like structured help but is unsure where to put her limited weeks.

Graduate students are the primary audience of the scientific-problem-selection skill, which belongs to the Bio-Research plugin in Anthropic's knowledge-work-plugins GitHub repository. The skill names three occasions for them: choosing thesis projects, qualifying exams and committee meetings. Of its nine component skills, it directs students to Skills 1-3, which cover ideation, risk and impact and are named Intuition Pumps, Risk Assessment and Optimization Function. It adds Skill 9, Meta-Framework, for the complete workflow. The suggested timeline is 2-4 weeks for comprehensive planning, so she can set aside that stretch before the exam.